A platform engineer, Nadia, set `mcpScheduledTaskApprovalLifetimeDays` to `0` and `mcpPersistentAlwaysAllowEnabled` to `false`, expecting every recurring job to ask before calling MCP tools. One developer's scheduled job in the Code tab still calls a tool with no prompt.

The likely cause is a saved allow rule. In Code sessions of Claude Desktop on 3P, an allow rule already in Claude Code's own settings files, such as one saved when the developer chose **Always allow** earlier, keeps allowing the tool under either setting until someone removes it. For a scheduled task, Nadia looks in the project's `.claude/settings.local.json` and removes the rule there.

The built-in Microsoft 365 connector's write tools are the exception. Claude Desktop ignores such a rule for them while `mcpPersistentAlwaysAllowEnabled` is `false`, and a saved rule doesn't allow them in a scheduled task's run in the Code tab.